A 400 error from a tool-using request to Claude Fable 5.2 or Claude Mythos 5.2 can come from an attempt to make a tool call mandatory. Neither model permits that, whether the request uses `{type: "any"}` or names a particular tool with `{type: "tool", name: "..."}`. This matches how Claude Fable 5.1 behaves. The place to fix it is the tool choice setting, which should be `{type: "auto"}` (what applies by default) or `{type: "none"}`.